Your own packaged workflow can run in all three of the Claude API, claude.ai and Claude Code, because each of them supports custom Agent Skills. Anthropic's ready-made packages for slides, spreadsheets, Word files and PDFs reach fewer places: the Claude API and claude.ai have these pre-built Agent Skills, and Claude Code does not. Teams building on Claude Managed Agents have a route to Skills as well, by attaching them in the agent's `skills` array or loading them from a GitHub repository mounted on the session.